**Paging or no paging when reading Claude Tag plugin IDs**

Two plugin reads behave differently around pagination. Asking what a single Bundle holds gives you everything at once, with no pages to walk; that request is Get Bundle Plugins in the Claude Tag API (beta, Claude Enterprise only). Asking which plugin IDs your organization has gives you a paginated list, and that lookup is the Plugins API. The second route has a restriction to plan for: if HIPAA readiness is enabled for the organization, the Plugins API isn't available to it.